A Lead Maintainer of the Model Context Protocol (MCP), one of the project's final decision makers, wants to adjust how the project is run. He considers raising the idea out loud at tomorrow's meeting and asking for a quick show of hands.

A change to MCP's governance structure needs a formal amendment proposal, which has four requirements:

1. It is submitted in writing, with a clear rationale for the change.
2. It contains the specific language that modifies the existing governance provisions.
3. It allows at least five days for comments before the vote.
4. It is decided by a recorded vote of the Core Maintainers, the group that drives overall project direction.

A spoken idea voted on the next day misses the written form, the exact wording and the comment period. Passing takes two-thirds of all Core Maintainers, followed by approval from LF Projects, LLC.